Passing work along and asking for advice are different kinds of help, and the Claude Managed Agents beta covers both. An agent can pass work along in two ways: by assigning tasks directly and reading what comes back, or by writing a background program that runs many agents and merges their output. For advice, it gets guidance from a model and remains the one doing the job. The direct route is called subagents, the program route dynamic workflows, and the guidance route an advisor, which Amazon Bedrock doesn't offer.